# How to load articles into MongoDB and search them for a Claude RAG chatbot (Python)

The Claude Cookbook tutorial "How to build a RAG system using Claude and MongoDB" (published March 6, 2024) builds a retrieval-augmented generation (RAG) chatbot, meaning one that looks up relevant documents and gives them to Claude as context. These steps cover its storage and retrieval half. They use PyMongo and assume three things already exist: `collection` (the `hacker_noon_tech_news` collection in the `tech_news` database), `combined_df` (a pandas DataFrame of tech news articles with an `embedding` column), and an Atlas vector search index named `vector_index`.

**1. Empty the collection.** The empty filter below removes every record that the collection holds, so run it only on a collection whose contents you are willing to lose. The tutorial does this to begin with a fresh collection.

```python
collection.delete_many({})
```

**2. Insert the articles as one batch.** Turn the DataFrame into dictionaries first, then insert them together.

```python
combined_df_json = combined_df.to_dict(orient="records")
collection.insert_many(combined_df_json)
```

**3. Define the search function.** `vector_search` takes the user's query string and the collection. It embeds the query through the VoyageAI helper `get_embedding`, runs a two-stage aggregation pipeline, and converts the cursor that MongoDB returns into a list.

```python
def get_embedding(text: str) -> list[float]:
    if not text.strip():
        print("Attempted to get embedding for empty text.")
        return []
    embedding = vo.embed(text, model="voyage-large-2", input_type="document")
    return embedding.embeddings[0]

def vector_search(user_query, collection):
    query_embedding = get_embedding(user_query)
    if query_embedding is None:
        return "Invalid query or embedding generation failed."
    pipeline = [
        {"$vectorSearch": {"index": "vector_index", "queryVector": query_embedding,
                           "path": "embedding", "numCandidates": 150, "limit": 5}},
        {"$project": {"_id": 0, "embedding": 0,
                      "score": {"$meta": "vectorSearchScore"}}},
    ]
    results = collection.aggregate(pipeline)
    return list(results)
```

Here `vo` is a `voyageai.Client`. With these settings MongoDB weighs 150 candidate documents and hands back the best 5.